`unset VAR` is the correct way to clear a credential environment variable that the Anthropic SDK should ignore, where `VAR` stands for the variable's name. Assigning `VAR=""` leaves it exported with an empty string, and an empty value can still win its slot in the SDK's credential precedence. Authentication then fails with an empty credential. For example:

```bash
unset ANTHROPIC_API_KEY
```